# Annotated payload: the `file` object, field by field

An upload can be stopped before storage and before it reaches Claude through the *file frame* of Inference hooks. Anthropic sends one to your AI security server when a member uploads a file covered by a file check, and your single verdict settles that upload. The conditions: a Claude Enterprise organization, with **Check files** on. File checks are in beta.

Around the `file` object, a typical body has `"type": "file"`, `request_id`, `tenant_id`, `session_id`, `actor`, `source` (for example `{"application": "claude-ai", "client": "web"}`) and `"metadata": {}`. With **Send file content** off, the object itself reads:

```json
{
  "file_name": "q2-report.docx",
  "media_type": "application/vnd.openxmlformats-officedocument.wordprocessingml.document",
  "size_bytes": 48213,
  "sensitivity_labels": {
    "type": "found",
    "labels": [
      {
        "type": "mip",
        "label_id": "33333333-3333-3333-3333-333333333333",
        "entra_tenant_id": "44444444-4444-4444-4444-444444444444"
      }
    ]
  },
  "content": { "type": "not_sent", "reason": "not_enabled" }
}
```

**`file_name` (string).** Either the caller supplied it or the upload route substituted its own. Long names may be shortened, usually with the extension intact, so the last characters before `.docx` are not dependable.

**`media_type` (string).** This is a best effort. Anthropic reads it from the bytes where it can and otherwise uses the caller's claim. If neither produces a type, you get `application/octet-stream`.

**`size_bytes` (integer or null).** The figure `48213` may have been reported by the caller. It is `null` if Anthropic doesn't know the size at the moment it sends the frame.

**`sensitivity_labels` (object, always present).** It records the outcome of Anthropic's search for labels. Here that search found one `mip` label, a Microsoft Purview Information Protection label.

**`content` (object, always present).** It carries the file or the reason the file isn't sent. In this payload nothing was sent, and the reason is `not_enabled`.